**Blast radius question: one customer-owned storage bucket down, dozens of Claude API workspaces. Which field ties a workspace to a bucket?**

Look at the `external_storage_id` fields nested under `inference_data_privacy` on each workspace. The `external_storage.failed` event from organization webhooks (beta) doesn't say which workspaces use the bucket, so you match them yourself through the Admin API:

1. List your workspaces with `include_default=true`.
2. Search those `external_storage_id` fields for the bucket's ID, the `estrg_`-prefixed value in the event's `data.id`.

Workspaces with a match are the ones the failure affects. Send the `anthropic-beta: efs-2026-10-01` header on the list request, because it's required for this lookup.